**Design note: network boundaries in self-hosted Claude Managed Agents**

A self-hosted Claude Managed Agents deployment has several components that touch the network, and each follows its own rule. You operate the server, its database and the sandboxes. Workers, the programs that accept work from the server, execute the agent's shell and file tools in the sandboxes.

*Workers.* The server's limited set of destinations says nothing about workers. Their network access is set by what you permit for the container, VM or other sandbox that hosts them. An agent's commands inherit it exactly, so a sandbox that can reach a host lets any command run through its worker reach that host.

*Egress gateway.* Running this component is your choice. It connects to the hosts that you list for it, and it transmits to those hosts the credential values that you stored for them.

*Web tools.* Web search and web fetch run at the inference provider, the service answering model calls, where that provider offers them. The server opens no connection of its own on their behalf. Both tools stay disabled until you enable them in the server's settings.

*Optional server integrations.* Several server connections exist only after you configure them. These are an OpenTelemetry collector, the identity providers listed for single sign-on, and a secret manager or key management service together with the services that issue the server's credential for it. Any further service that you configure the server to call also becomes a destination.